Which part of a trade study is worth the most, and which part do people most often leave out? The Claude for Manufacturing plugin gives one answer to both questions: the sensitivity analysis, in which the weights on the scoring criteria are shifted to find out whether the same option still wins. That judgment comes from the reference document on sensitivity analysis inside the plugin's trade-study-report skill, which describes the step as both the most valuable and the most skipped.